A consulting firm has just signed a new customer, and Tomasz, its internal tools developer, needs that customer to become an option in a category the firm already uses to label its Claude projects. He also wants to see the current options first, so that he does not add a duplicate.

In the Anthropic Python SDK's beta organization API, the category is a project tag key and each option under it is a value. Tomasz checks existing values with `client.beta.organization.apps.project_tag_keys.values.list(project_tag_key_id, **params)`, which returns a `SyncPageCursor[BetaProjectTagValue]`. He adds one with `values.create(project_tag_key_id, **params)`, which returns a `BetaProjectTagValue`.

```python
def add_value(client, project_tag_key_id, **params):
    return client.beta.organization.apps.project_tag_keys.values.create(
        project_tag_key_id, **params
    )
```

Both calls use /v1/organizations/apps/project_tag_keys/{project_tag_key_id}/values. Listing sends GET to that path, and creating sends POST.